Hana's team retired a calendar MCP server, but one Claude Code session run through `claude -p` was still paused on a call to it. She is about to abandon the session and start over, losing a long conversation.

She can keep it. The paused call is a deferred call, created when a `PreToolUse` hook returned `"defer"`, and resuming now reports `stop_reason: "tool_deferred_unavailable"`. There are two ways out:

* **Run the call**: make the tool available and resume again.
* **Drop the call**: resume with a prompt and the environment variable `CLAUDE_CODE_DROP_UNAVAILABLE_DEFERRED_TOOL` set to `1`.

Since the server is gone, dropping fits. Claude receives an error as the call's result and answers Hana's prompt, and no call is pending when she resumes later. Versions before v2.1.319 dropped the call whenever a prompt arrived, answering without the tool's result.